**How to get a Claude Slides deck ready for a live talk**

Claude Slides builds a deck beside a conversation with Claude, where you can edit, present and download it. These steps take a drafted deck to the point where you can speak from it.

1. **Supply the pictures yourself.** Claude may not be able to find or create photos for you. Attach the logos, product shots and photos you want to the conversation, or drop them onto a slide by hand.

2. **Move the words off the slides.** Claude can write speaker notes, the text a presenter reads while the audience looks at the slide. If you ask for them as a script to read from, the slides can carry less text. A request might be: "Write speaker notes for every slide as a script I can read aloud." You can also type your own notes under each slide. Whoever writes them, notes never appear on the slide itself.

3. **Run it.** Present plays the deck full screen from inside Claude. After the deck has notes, Present with speaker notes opens a second window that holds your notes, a clock, and the current and next slides. That option depends on notes existing, so finish step 2 first.

4. **Make a file for anyone who can't open the deck's link.** Choose Download and save the deck as Web page (.html). The file plays in a browser the way Present does, and the slide transitions are kept.